`client.beta.memory_stores.memories.list(store.id, path_prefix="/")` is iterated with a `for` loop in the Python SDK, and each entry needs a type check before its fields are read. For a Claude Managed Agents memory store (public beta, text files kept across sessions), an entry of type `"memory"` offers `m.path`, `m.content_size_bytes` and `m.content_sha256`. An entry of type `"memory_prefix"` is a directory-like node with only `m.path`.

```python
for m in client.beta.memory_stores.memories.list(store.id, path_prefix="/"):
    if m.type == "memory":
        print(f"{m.path}  ({m.content_size_bytes} bytes, sha={m.content_sha256[:8]})")
    else:  # "memory_prefix"
        print(f"{m.path}/")
```